Comparing the first and second halves of November 2026, an analyst at a patent illustration studio concludes that staff suddenly started searching the web through Claude far more. The numbers come from `web_search_count` in the List User Activity endpoint of the Claude Enterprise Analytics API.

Part of the jump may be a counting fix. As reported on November 23, 2026, the top-level `web_search_count` had not counted every search tool that Claude uses in chats, so it left out some searches. The fix included them, so the count can be higher. Most added searches came from Chat and Cowork unified.

The fix applied to data for November 17, 2026 (UTC) and later, and did not recount earlier days. The analyst pulls those later days again, since saved counts can change, and marks November 17 as a break in the series.